**Ending a leftover `claude-swarm` session**

A `claude-swarm` tmux session left behind by a Claude Code agent team (experimental) is ended in three shell steps. List tmux's sockets and look for `claude-swarm-` followed by the process ID of the lead, the team's coordinating session:

```bash
ls "${TMUX_TMPDIR:-/tmp}/tmux-$(id -u)/"
```

Check that the lead has exited, using that ID:

```bash
ps -p <lead-pid>
```

Continue only if the output is just a header line. A listed process means you skip this socket, so you don't end a running team. Then end the session:

```bash
tmux -L claude-swarm-<lead-pid> kill-session -t claude-swarm
```

The message `no server running` means the session has already ended.